# Setting timeouts for Claude API calls in the Anthropic Java SDK

A non-streaming request sent through the Anthropic Java SDK times out after 10 minutes unless the application says otherwise. The SDK offers two places to choose a different limit, and both take a `java.time.Duration`.

**For one call.** Build a `RequestOptions` object (from `com.anthropic.core.RequestOptions`) and supply it as the second argument, after the request parameters. Here `client` is an `AnthropicClient` and `params` is a `MessageCreateParams`:

```java
import com.anthropic.core.RequestOptions;
import com.anthropic.models.messages.Message;
import java.time.Duration;

Message message = client
    .messages()
    .create(params, RequestOptions.builder()
        .timeout(Duration.ofSeconds(30))
        .build());
```

**For every call.** Put the timeout on the client builder, where it becomes the default for all method calls made with that client:

```java
import com.anthropic.client.AnthropicClient;
import com.anthropic.client.okhttp.AnthropicOkHttpClient;
import java.time.Duration;

AnthropicClient client = AnthropicOkHttpClient.builder()
    .fromEnv()
    .timeout(Duration.ofSeconds(30))
    .build();
```

Check for streaming calls before choosing a short value. A `timeout` that covers the whole request also applies to streams, so `Duration.ofSeconds(30)` ends any stream that runs past 30 seconds. An application that mixes quick lookups with long streamed answers can attach the 30-second limit to the quick calls through `RequestOptions` and leave it off the client.

Timeouts also interact with retries. Connection errors and timeouts belong to the failures that the SDK retries automatically, along with 408 Request Timeout, 409 Conflict, 429 Too Many Requests and 5xx server errors.